If you keep `DO_NOT_TRACK` or `DISABLE_TELEMETRY` in your environment and Claude Code refuses to start Remote Control (continuing a local session from a phone or browser), check the installed version. Any release from v2.1.154 to v2.1.282 responds to either variable with the error "Remote Control requires feature-flag evaluation". Updating to a Claude Code version that allows Remote Control alongside these variables resolves it, except where the organization requires Trusted Devices, which calls for unsetting the variable.